The `tool_call` event in Inference hooks for Claude Enterprise fires when Claude's response contains tool calls, and it fires before any of those calls runs. Two settings must both be on for it: **Validate tool calls** and **Check prompts and tool calls**. The organization's AI security server, the HTTPS service that allows or denies, returns one verdict that covers every tool call in the response.